# Reference: environment variables that steer ant CLI authentication

Several environment variables decide which credential, workspace and host the `ant` CLI for Claude Platform uses. A profile, mentioned below, is a named sign-in created by `ant auth login`. The active profile serves any command that doesn't name one.

| Variable | Purpose | Flag counterpart |
|---|---|---|
| `ANTHROPIC_API_KEY` | Holds an API key (`sk-ant-api03-...`), an alternative to signing in | |
| `ANTHROPIC_BASE_URL` | Points the CLI at a different API host | `--base-url` |
| `ANTHROPIC_WORKSPACE_ID` | Names the workspace to run in, as a `wrkspc_...` ID | `--workspace-id` |
| `ANTHROPIC_PROFILE` | Names a profile | `--profile` |
| `ANTHROPIC_GOOGLE_CLOUD_PROJECT` | Project ID for Google Cloud | `--google-cloud-project` |
| `ANTHROPIC_GOOGLE_CLOUD_WORKSPACE_ID` | Workspace ID for Google Cloud | `--google-cloud-workspace-id` |

**Keys and workspaces.** Keys are available in the Claude Console at https://platform.claude.com/keys/api-keys. With a personal or service account key scoped to the organization, specify a workspace; the CLI reads `ANTHROPIC_WORKSPACE_ID` automatically.

**Google Cloud.** The last two variables apply to Claude Models on Google Cloud (Anthropic managed), where `ant` uses Google Application Default Credentials instead of a key or `ant auth login`.

**Precedence.** `ANTHROPIC_API_KEY` or `ANTHROPIC_AUTH_TOKEN` outranks the active profile and also a profile named by `ANTHROPIC_PROFILE`. API requests then carry that credential, and `ant` says so in a note on stderr.

**Where `--profile` differs from its variable.** These rules hold for the latest version of `ant` when no key or token is piped to the command. Passing `--profile` causes `ANTHROPIC_BASE_URL` to be ignored. A nonexistent profile named by `--profile` makes requests fail, whereas one named by `ANTHROPIC_PROFILE` makes them fail unless `ANTHROPIC_API_KEY` or `ANTHROPIC_AUTH_TOKEN` is set.